An app that reads Zoom Contact Center teams might fetch one team, list every team, find a team's parent and child teams, or list its agents and supervisors. The Zoom plugin for Claude, part of Anthropic's knowledge-work-plugins repository, maps all of these Teams endpoints to the same permission in its granular OAuth scopes reference. That single scope is `contact_center:read:team:admin`.